Why would the `cma-server` chart for self-hosted Claude Managed Agents refuse a `helm upgrade` that changes just one setting, after installing on Kubernetes without complaint? One cause is a values file missing its version line. The install step tolerates the omission, but later upgrades don't. The missing piece is `release`, a top-level key in `cma-server-values.yaml` set to the same version as the image `TAG`, such as `1.2.3`.